Sending `fine-grained-tool-streaming-2025-05-14`, the beta header for fine-grained (unbuffered) tool streaming, alongside a computer use or browser use toolset entry makes the Claude API reject the request. The two cannot appear together. To fix it, drop the header, then add `eager_input_streaming` set to `true` on whichever user-defined tools should stream their input without buffering.